**Counting calls: a way to sort latency techniques for Claude API agents**

An agent built on the Claude API works in a loop: it calls the model, runs tools, and calls the model again. Every pass waits for output to begin, a delay called time to first token (TTFT). Because the delay recurs on each call, the number of calls is often the dominant term in a multi-turn agent's latency. Agent-loop efficiency attacks that term in two ways, by reducing the number of calls and by making calls overlap.

A message thread works on another term. With the `thread` request field, each call after a conversation's first sends only its new messages, so those calls start sooner from the client's point of view.

Sorting a workload by its calls shows where a thread has no effect:

- **One call in total.** A classifier that answers in a single request has no later call to shorten.
- **Many calls, but the wait is measured on the first.** That call sends everything regardless.
- **Many calls, with history rebuilt by the code.** A thread cannot speed this up.
- **Many calls, with short prompts.** The likely verdict is "can't tell".

Agents with many calls and a long history remain, and these often need context editing or compaction, which clear or summarize older content. A thread may exclude a technique of that kind. When it does, and the agent needs the technique, the thread and the technique are alternatives to be measured against each other. Anything adopted as a replacement for the excluded technique alters the model's input, so recall on the eval has to be tested again.